**A coworker told me to set up a "routine" in Claude Code, but I can't find anything by that name. Was it removed?**

It was renamed. What used to be called routines are now cloud scheduled tasks, and the command for them is `/schedule`. The old name lives on as an alias, so `/routines` still works.

With `/schedule [description]` you can create a scheduled task, update one, list them, or run one. The description is optional, and Claude takes you through the setup in conversation. Once a task exists, you can also ask Claude about that task's recent runs.